Three beta headers come up when working with dreams, the research preview memory-curation jobs in Claude Managed Agents: `dreaming-2026-04-21` for dream endpoints, `managed-agents-2026-04-01` for sessions and `agent-memory-2026-07-22` for memory stores. Application code does not have to choose among them by hand. A Python call such as the one below passes no header value, because the Claude SDK attaches the correct one automatically:

```python
client.beta.dreams.cancel(dream.id)
```